# Briefing: The Environment-Aware Command `run-checks.md`

**What it is.** `commands/run-checks.md` is the "Environment-Aware Command" example in the command-development skill of the plugin-dev plugin, in the anthropics/claude-plugins-official repository. It shows a Claude Code plugin slash command whose behavior adapts to the environment name given as its first argument, `$1`.

**How it starts.** The command loads a configuration file named after the environment, using an `@` file reference and `${CLAUDE_PLUGIN_ROOT}`, the variable that makes paths to plugin files portable. Inline bash then picks a check level.

```markdown
---
description: Run environment-appropriate checks
argument-hint: [environment]
allowed-tools: Bash(*), Read
---

Environment: $1

Load environment configuration: @${CLAUDE_PLUGIN_ROOT}/config/$1-checks.json

Determine check level: !`echo "$1" | grep -E "^prod$" && echo "FULL" || echo "BASIC"`
```

**Which scripts it lists.** All six live under `${CLAUDE_PLUGIN_ROOT}/scripts/`. Production has four: `test-full.sh` for the full test suite, `security-scan.sh` for the security scan, `perf-check.sh` for the performance audit and `compliance.sh` for the compliance check. Non-production environments have two: `test-basic.sh` for basic tests and `lint.sh` for a quick lint.

**How results are judged.** Each environment has its own standard in the prompt:

```markdown
**Production:** All checks must pass with zero critical issues
**Staging:** No critical issues, warnings acceptable
**Development:** Focus on blocking issues only
```

**What it asks for at the end.** The last line is "Report status and recommend proceed/block decision."